**Q: Besides books and contacts, what else can I manage through the address book endpoints in Zoom Contact Center? I especially want to see the extra fields on one contact.**

A: The Address Books tag of the Zoom Contact Center API, as listed in the Zoom plugin for Claude, also covers custom fields and address book units. Custom fields live under `/contact_center/address_books/custom_fields` and units under `/contact_center/address_books/units`. Both support list (GET) and create (POST) on those paths, plus get (GET), update (PATCH) and delete (DELETE) once you append `{customFieldId}` or `{unitId}`. To see one contact's custom fields, call `ListContactCustomFields`, whose path takes only the contact ID and no address book ID:

```
GET /contact_center/address_books/contacts/{contactId}/custom_fields
```